**Q: Some of my MCP form answers from Claude are missing keys, and my "subscribe" checkbox is sometimes `false`, sometimes absent. Should I mark it required to make it consistent?**

No, leave boolean fields out of `required`, because Claude doesn't treat a required boolean the same way everywhere. Treat both `false` and a missing boolean as no.

These variations are expected for elicitation forms, which a Model Context Protocol (MCP) server sends to collect input, in a Claude chat conversation on specification version 2026-07-28:

- An empty optional field can be left out of `content`.
- A text field whose default the person cleared can come back as an empty string.
- An unticked checkbox can come back `false`.

Write your parsing to accept each of these cases.